An embedding host has several signals that its decider, the process ruling on each proxied request, has died: the proxy exits, and the change shows at the host's own end of the lifeline pipe and of the decider stream. Requests still waiting for a verdict at that moment receive 503. This failure behaviour belongs to `srt-proxy`, the mode of Anthropic's Sandbox Runtime that runs the HTTP proxy with no sandboxed child.